# Plan review: a headless agent calling an MCP server

**Proposal under review.** A cloud job calls our Model Context Protocol (MCP) server overnight while no user is present. It authenticates with an API key pasted into its configuration. The author writes: "MCP has committed to shipping DPoP in the next release, so we'll switch to it then."

**Comment 1: this is a known gap.** The MCP roadmap last updated 2026-11-16 describes our situation closely. MCP authorization presumes a person with a browser at the moment of consent, yet callers are increasingly agents: cloud workloads holding their own identity, agents working for an absent user, and agents spawning sub-agents whose authority should be narrower than the parent's. Pasted API keys and long-lived refresh tokens are what existing servers lean on. The roadmap wants a standardized way for servers to handle agent identities and intends to keep improving security by adopting existing standards.

**Comment 2: "committed" overstates it.** DPoP stands for Demonstrating Proof of Possession. The roadmap's plan is for the Agent Identity Working Group to finalize the specification for DPoP and to focus on getting widespread adoption. That group is itself forming during this roadmap period. The roadmap reflects current thinking rather than firm commitments, so the item may be delivered differently than described or deferred. Please reword the sentence to say that DPoP is planned, and remove the dependency on a specific release.

**Comment 3: name the contacts.** This work falls under the priority area "Agent Identity and Enterprise-Ready Security". Paul Carleton and Den Delimarsky are its Core Maintainers, and people interested in contributing can reach them on Discord.